Retiring an MCP tunnel on Claude Platform takes four moves in the Claude Console. First, open the MCP tunnels page at `platform.claude.com/workspaces/default/resources/mcp-tunnels`. Second, use the workspace picker in the sidebar to switch to the workspace the tunnel belongs to. Third, find the tunnel in the list and open its row menu. The last move is selecting **Archive**, which is the name of this irreversible operation. MCP tunnels carry traffic to MCP servers inside a private network and are a research preview feature.